Four steps recurred when very different companies, and teams inside Anthropic, took up Claude Cowork: they linked Claude to real work, received a single deliverable, captured what had worked by encoding it as a skill, and then bundled and shared the result. Anthropic reports this pattern in its guide "Deploying Claude across your organization," which states that "the arc was the same" despite how much those organizations and teams differed.